**Which products does Docfarm compare itself to?**

Four of them: DocSend, Gamma, Lovable and v0. Docfarm is a plugin in the Claude marketplace for hosting, sharing, tracking and collaborating on content built with AI, and its listing calls it "the ultimate DocSend, Gamma, Lovable, and v0 alternative built for modern, remote, and distributed global workflows." That positioning is Docfarm's own claim about its product. The sentence names both the tools it offers to replace and the remote, distributed way of working it says it is built for.